**Q: If I redline something with Claude in Word and then need to update the client, I assume I have to rebuild all the background from scratch. True?**

No. With Claude for Microsoft 365, context carries across the suite. Anthropic's guide to Claude for the legal industry gives this very case: a redline drafted in Word can be turned into a client update without rebuilding anything.

Claude for Microsoft 365 covers add-ins for Word, Outlook, Excel and PowerPoint, plus a connector that reaches content in places like Teams, SharePoint and OneDrive. The guide lists it as best for in-place drafting, redlining and comparison across the Microsoft 365 suite, with all legal staff as its primary users.